`session.updated` and `session.deleted` report changes to the session itself in Claude Managed Agents (beta). The first is sent when an update request changed one field or more. It lists just the fields that changed, and the updates apply on the next turn. The second means the session was deleted: any active event stream ends, and no further events come from that session.